**Can someone trace two turns for me with numbers? First request to Claude has 10 blocks, second has 15, and I mark the final block for caching both times.**

With `cache_control` on the final block of each request, Claude prompt caching behaves as follows. On turn 1 the cache holds no prior entries, so nothing is read and the system writes an entry at block 10. On turn 2 the breakpoint is block 15, which has no entry yet. The system walks backward until it reaches block 10, where the turn-1 entry matches, giving a cache hit. Only blocks 11 through 15 are processed fresh, and a new entry is written at block 15. The hit depends on blocks 1 through 10 being unchanged, as they are when you only append.